**Q: I've got several ideas for speeding up our Claude API backend. Can I bundle them into one edit and time the lot?**

Keep them separate. The claude-api skill's `/claude-api latency-optimize` workflow makes changes one at a time, or each as its own patch, so that any one of them can be reverted alone. If one of your ideas doesn't hold up, you can then pull it out and leave the others in place.

Settings that you're only measuring belong in a test runner or behind a flag while you time them.

Writing the edit doesn't settle anything either. An edit stays a proposal until it's measured, and it's called a win only when the wait fell and your project's eval, its test of answer quality, shows that quality held.